# Anatomy of a `fallbacks` list

The fragment below is part of a request that uses server-side fallback, a beta (`server-side-fallback-2026-07-01`) that retries a refusal on another model. Uppercase names are placeholders.

```json
{
  "model": "claude-sonnet-5-6",
  "fallbacks": [
    {"model": "FIRST_PERMITTED_MODEL", "max_tokens": 2048},
    {"model": "SECOND_PERMITTED_MODEL"}
  ]
}
```

**The top-level `model`** is the requested model. The feature supports `claude-sonnet-5-5`, `claude-sonnet-5-6`, `claude-opus-5`, `claude-opus-5-5`, `claude-opus-5-6`, `claude-mythos-5-1`, `claude-mythos-5-2`, `claude-fable-5`, `claude-fable-5-1` and `claude-fable-5-2`. It is offered on two platforms, both in beta: the Claude API and Claude Models on Google Cloud (Anthropic managed).

**The value of `fallbacks`** is a list here, with room for one more entry, since three is the ceiling. A fourth would return `fallbacks: List should have at most 3 items after validation, not {count}`. The string `"default"` can replace the list, while any other string returns `fallbacks: Input should be a valid array`.

**Each entry's `model`** must be a permitted fallback for the requested model, as shown by `allowed_fallback_models` on `GET /v1/models/{model}`. The 400 error `'{entry}' is not a valid fallback target for '{model}'` has three causes: the model is off that list, the caller lacks access to it, or it is the requested model, `claude-sonnet-5-6` in this fragment.

**The remaining entry fields** are limited to `max_tokens`, `output_config`, `speed` and `thinking`. Other fields can be set only on the request, and an entry that includes one returns `fallbacks.{index}: '{field}' is not a supported field` until it is removed. Within an entry's `thinking`, the type `between_tools` is refused; it goes on the request's top-level `thinking`, or the entry takes another type.